Over several months, platform engineer Farid has hooked up many outside tools to his coding setup for various jobs. Today he is editing a small command-line utility that needs none of them, and he wonders whether those idle connections cost him any working memory.

They cost some. In Claude Code, these connections are MCP servers, which supply tools Claude can call. By default, a connected MCP server loads only its tool names and instructions into context, and Claude loads a tool's full details when it needs that tool. Even so, each server takes up some space in the context window, which is finite.

Farid should consider turning off the servers that have nothing to do with his current project. Running `/context` before and after shows him the context size and what changed.